**Which fields nest where in an `mcp_oauth` credential?**

*Adding Notion's MCP server credential to a Claude Managed Agents vault. I can't tell whether `client_id` and the refresh token sit next to `access_token`.*

They sit one level deeper. `display_name` and `auth` are at the top. Inside `auth` go `type`, `mcp_server_url`, `access_token`, `expires_at` and `refresh`. The `refresh` object holds `refresh_token`, `client_id`, `token_endpoint` and `token_endpoint_auth`:

```json
{
  "display_name": "Notion (workspace-foo)",
  "auth": {
    "type": "mcp_oauth",
    "mcp_server_url": "https://mcp.notion.com/mcp",
    "access_token": "<current access token>",
    "expires_at": "2026-04-02T14:00:00Z",
    "refresh": {
      "refresh_token": "<refresh token>",
      "client_id": "<your OAuth client_id>",
      "token_endpoint": "https://api.notion.com/v1/oauth/token",
      "token_endpoint_auth": { "type": "none" }
    }
  }
}
```

The `"none"` value shown here is for a public OAuth client, one with no secret.